A developer running a recipe discovery app has an assistant that hunts across many sources to answer questions like "what can I cook with leeks and leftover rice?" The job is everyday work, so she wants a model that responds quickly, reasons well, and doesn't burn through tokens while searching.

Claude Sonnet 4.6 matches that profile. Anthropic launched it on February 17, 2026 as a balanced model that combines speed and intelligence for everyday tasks. It delivers improved agentic search performance, meaning searches the model carries out over several steps as an agent, while consuming fewer tokens.

Two other capabilities help when a question gets harder or the material gets longer. Claude Sonnet 4.6 supports extended thinking, and it supports a 1M token context window. That large window was in beta when the model launched.